A background worker that queues paused Claude turns and finishes them later depends on two properties of the value it keeps: how long that value stays usable and how large it is. The value is the `token` inside `stop_details.resumption`, returned when the type is `available`. Its lifetime bears on how long a job can wait in the queue, and its size bears on where the worker stores it. Both properties are part of the request limits of Resumable Messages, the Claude API beta identified by the header `resumption-2026-10-08`.